**Q: Header or body? I've seen both described for enabling Claude betas on Amazon Bedrock and can't tell which one is correct.**

Each is correct for a different API. Claude in Amazon Bedrock, meaning the `bedrock-mantle` endpoints, takes the names of beta (experimental) features in the `anthropic-beta` header:

```http
anthropic-beta: feature1
```

The InvokeModel API doesn't read them from a header. It looks in the request body for an array called `anthropic_beta`:

```json
"anthropic_beta": ["feature1", "feature2"]
```

Put one name in each element of that array, and note the spelling: the body field has an underscore, while the header has a hyphen. The beta names themselves are the same on every platform that accepts them, though not every platform accepts every beta.